**Mods and permissions in Claude Code 2.1.321**

Mods in Claude Code can be written by Claude, and they can make tool calls of their own through `$.tool.call` and `$.mcp.call`. Version 2.1.321 changed when they turn on, how their calls are checked and how they load.

The first change covers mods that Claude writes. In auto mode and in bypass mode, such a mod now turns on without asking. This holds even when managed settings include `allowUnsandboxedCommands: false` or `allowManagedDomainsOnly`. In `dontAsk` mode the result is different: a mod that Claude wrote does not load.

The second change covers what a mod does once it is running. A call made through `$.tool.call` or `$.mcp.call` raises no permission prompt. The user's own ask rules do not produce one, and neither do `dontAsk` or `-p` runs. Two controls remain in force over these calls: deny rules and organization policy.

Loading changed in two places that both involve `.claude/skills` folders. Headless sessions now reload mods in `.claude/skills` when the mods' files change, and an environment variable turns that reloading off:

```bash
CLAUDE_CODE_PLUGIN_DIR_WATCH=0
```

Nested skill loading was also narrowed. When Claude works on files inside `~/.claude/plugins`, the `.claude/skills` folders found inside that directory no longer load.